Claude Code can search the web. When Anthropic's agentic coding tool needs documentation or the latest API references to complete a task, it can look them up for you. Web search sits alongside its other practical abilities, which are reading and understanding a codebase, editing files across a project, and running terminal commands.